Kenji leads a front-end team and wants Claude Code told immediately when a file it just wrote fails the linter, with an explanation of which rule was broken.

A `PostToolUse` hook, which runs after a tool completes, handles this. His script runs the linter and, on failure, returns `decision` set to `"block"` together with a `reason`, the explanation shown to Claude, such as "Unused import on line 3." Claude Code adds that `reason` next to the tool result.

The word "block" can mislead. Claude still sees the tool's original output, and the file has already been written by the time the hook fires. If Kenji also wants to change what Claude reads as the result, he needs a different field, `updatedToolOutput`, whose value must match the tool's output shape.